Task 4 of the initiating-coverage skill in `anthropics/financial-services` uses one naming convention for every chart file it creates: the word `chart`, a number, and a description, saved with a `.png` extension. The numbers run sequentially by each chart's position in the report, not by the order in which the charts were created.

```
chart_[NUMBER]_[DESCRIPTION].png

chart_28_dcf_sensitivity_heatmap.png
```